**If I change only the model ID on a Claude Managed Agents agent, the other model settings get merged in and kept, don't they?**

They don't. The `model` field can hold `effort`, `speed` and `inference_geo` alongside the ID, and an update to a new model replaces the entire value. Any setting you omit is reset. Retrieve the agent first to see what it has, then resend what you want to keep. In Python, for the retrieved `agent`:

```python
updated_agent = client.beta.agents.update(
    agent.id,
    version=agent.version,
    model={
        "id": "claude-opus-5-6",
        "effort": "medium",
        "inference_geo": "us",
    },
)
```

Change or drop those two settings to suit your agent. Claude Managed Agents is in beta.